Consider a Claude Managed Agents (beta) agent advised by `claude-opus-5-6` that is being upgraded to Claude Fable 5.2. Keeping the existing advisor will not work, because the new agent model does not accept it; the same is true of an upgrade to Claude Mythos 5.2. The `model` field of the `advisor` member, which names the model consulted for guidance, has to change along with the agent, and its acceptable values are `claude-fable-5-2` or `claude-mythos-5-2`.

```json
"advisor": {"type": "enabled", "model": "claude-mythos-5-2"}
```